Two values on a compaction block in the Claude beta Messages API have to make the trip from response to later request without any change. One is opaque metadata left by an earlier compaction, and the other is the signature returned with the block. An application copies both character for character when it resends the block with `type: "compaction"`. These optional fields are named `encrypted_content` and `signature`.

```json
{
  "type": "compaction",
  "signature": "VALUE_COPIED_FROM_RESPONSE",
  "encrypted_content": "VALUE_COPIED_FROM_RESPONSE"
}
```